**No summary came back from my Claude compaction request. What should I change before resending?**

Read `stop_reason` on the 200 response. For on-demand compaction (Claude API beta `compact-2026-09-04`), in which Claude returns a summary block for the conversation, three values point to a specific fix:

- `"max_tokens"`: the summary got cut off before it finished. Raise `max_tokens` and send the request again.
- `"model_context_window_exceeded"`: the summarization prompt had no room to fit. Shorten `instructions` or send fewer messages.
- `"tool_use"`: the model called a tool when it should have written the summary. Resend with `instructions` telling it not to call tools.

In all three cases `content` is empty, and continuing without a summary and compacting at a later turn is also allowed.